To chart each designer's Claude usage day by day, Oluwaseun wrote a loop that makes one request per day and stitches the answers together.

The `bucket_width` parameter of the Claude API's `GET /v1/organizations/analytics/user_usage_report` does that splitting for him. It sets the time-bucket granularity to `1d`, `1h` or `1m`. A user then gets one row per time bucket with usage, and each row's `starting_at` and `ending_at` are populated.

```http
GET /v1/organizations/analytics/user_usage_report?starting_at=2026-05-04T00:00:00Z&ending_at=2026-05-11T00:00:00Z&bucket_width=1d
```

The `ending_at` query parameter becomes required once `bucket_width` is set, and with `bucket_width="1m"` the range may span at most 24 hours. Buckets count toward `limit`, so one page can hold several rows for the same person. The endpoint is a legacy report for Claude Enterprise plan organizations and requires an API key with the `read:analytics` scope.